US-only inference is a security feature of the Claude Enterprise plan. It keeps the organization's inference, meaning the running of the model to produce responses, within the United States. It belongs to the security features that Enterprise adds on top of the Team plan, alongside audit logs, custom data retention controls, and customer-managed encryption keys.